**Splitting Claude usage by model, tier and workspace at once**

Finding out which workspace used which Claude model on which service tier can be done with one query to Anthropic's Admin API. The `usage_report/messages` endpoint, called with an Admin API key, can label every result with a `model`, a `service_tier` and a `workspace_id`, and those three fields can be read row by row. They are requested by listing all three dimensions in the array query parameter `group_by[]`. In a Python params dictionary, the entry is:

```python
"group_by[]": ["model", "service_tier", "workspace_id"],
```